**A weekend upload that isn't in the repository**

Monday's Terraform plan at a campsite-booking service wants to republish the agent's check-in instructions, although nobody edited those files in the repository. It also prints the warning "Skill changed outside Terraform".

The instructions are an `anthropic_skill`, the Anthropic Terraform provider's resource for publishing a folder of files as a skill. The warning means that someone published a version of that skill outside Terraform. The plan can't show what changed in the skill's files. Terraform proposes to publish the files declared in the configuration as a new version, and the next apply does that.

An agent that lists the skill in `skills` without a `version` uses the latest version, so after the apply it uses the declared files. To keep the weekend edit, put it into the declared files before applying.